# How to read security posture results from the Claude Compliance API without misjudging them

**1. Request the posture.** Send a GET request to `/v1/compliance/organizations/{organization_id}/security_posture`, filling in the path parameter for the organization you are checking. The endpoint returns that organization's security controls and their current results.

**2. Expect at least one control.** The response's `controls` field is an array of objects, and it is never empty. A `SecurityPostureRetrieveResponse`, the object this endpoint returns, always lists one or more controls.

**3. Do not count an absent control as passed.** Although the array always has entries, it may not have an entry for every control. One reason for a gap is that the control concerns a feature that the organization cannot have. When you look for a particular control and fail to find it, record it as missing, because a missing control is not a pass.

**4. Check whether attestation comments were read.** The `comments_status` field answers this question. Among its values are `"available"`, `"not_enabled"` and `"not_permitted"`, and two further values exist besides those three.

**5. Plan for new status values.** More values can be added to `comments_status`. If a response contains a value that you do not recognize, read it as `unavailable`.

Steps 3 and 5 both deal with something a client did not expect, and each has its own rule. An expected control that has no entry must not be treated as passing, and an unknown `comments_status` value is handled as `unavailable`.